The dashboard on Hiro's wall says one of his teams opens almost no pull requests with Claude Code, though he reviews plenty of them. That team has Claude create its requests through a connected code-hosting server instead of a command-line tool, and Hiro has been tallying them manually.

The number comes from `claude_code.pull_request.count`, an OpenTelemetry (OTel) metric emitted by Claude Code. It used to count only pull requests and merge requests (PRs/MRs) created by shell commands. Claude Code 2.1.129, released May 6, 2026, made it also count those created via MCP (Model Context Protocol) tools. Hiro's step is to move the team to 2.1.129 or later. When comparing periods, he should remember that figures from earlier versions left out MCP-created PRs/MRs.